**`resumption_token_unusable` after changing endpoints**

`resumption_token_unusable` is an error that a Claude API request might fail with when a paused Resumable Messages turn (beta header `resumption-2026-10-08`) moves between a Message Batch and `/v1/messages`. The rule is to resume a turn on the endpoint where it paused. One move is ruled out entirely: a turn that sets `fallbacks` or `speed` (`Fallbacks` or `Speed` in the C# and Go SDKs) can't move to a batch.